A language-learning app scores pronunciation recordings slowly. To keep requests small, the developer offers Claude its tool for pausing only once scoring begins and withdraws it afterwards. Cache misses appear, along with occasional 400 errors.

That tool is the wait tool of async tools on the Claude Messages API, which Claude calls when it has nothing to do until a result arrives. Adding it to a request changes `tools`, and a change to `tools` invalidates the prompt cache. Declaring it in `tools` on the first request avoids that.

The errors come from the withdrawal. With mid-conversation tool changes, any request that has a running result (`status: "running"`) or a late result (a later `tool_result` for the same call) must have the wait tool available after the last message. Otherwise, the request returns a 400 error, so the app leaves the tool available.